**`APIError` sounds like it only covers errors that the server sends back. Do dropped connections to Claude need some other base class?**

They share the same one. The Anthropic Python SDK raises a subclass of `anthropic.APIError` in both situations: when it can't connect to the Claude API, and when the API returns an error response with a 4xx or 5xx status.

```python
import anthropic

client = anthropic.Anthropic()

try:
    client.messages.create(
        max_tokens=1024,
        messages=[{"role": "user", "content": "Hello, Claude"}],
        model="claude-opus-5-6",
    )
except anthropic.APIError as err:
    print(err)
```

When you need more detail on a failure, two subclasses hold it. `APIConnectionError` is raised when the API is unreachable or the request times out, and `APIStatusError` is raised when the API returns an error response.